A revoked or disabled customer-managed key (CMEK) causes requests to its Claude Platform workspace to fail, though not always at once. The failures begin up to an hour after the revocation or disabling. This timing applies when the key has already taken effect on the workspace. The CMEK is your organization's own key, held in your key management service and attached to the workspace so that Anthropic encrypts your data with it.